Mei, a bioinformatician, wrote a small local script that gives Claude access to her lab's sample index. It starts when she launches Claude from one folder and fails from others, so she has taken to always changing directory first.

The script is an MCP server, and its entry in her Claude Code configuration points to `./tools/index_server.py`. When `command` or `args` uses a relative file path, the server can fail to start from some directories. Local scripts should be given absolute paths, so Mei replaces the value with the full location, such as `/home/mei/lab/tools/index_server.py`.

Executables on the `PATH`, such as `npx` or `uvx`, are an exception and work as-is, so she does not need to expand those names. She can run `/mcp` from a folder that used to fail to check the server's status.